**Q: How would I get sentiment and action items onto a dashboard while a Zoom meeting is in progress?**

A: The AI Companion Integration guide in the partner-built Zoom plugin for Claude (anthropics/knowledge-work-plugins) calls this the real-time AI processing pattern. It relies on RTMS, the SDK for live Zoom transcript streaming, which needs Zoom's approval. For each `transcript` event, the handler sends `data.text` to your own AI service, once for sentiment analysis and once for action-item extraction. It then updates a live dashboard with both results:

```javascript
rtmsClient.on('transcript', async (data) => {
  // Send to your AI service for analysis
  const sentiment = await analyzesentiment(data.text);
  const actionItems = await extractActionItems(data.text);

  // Update live dashboard
  updateDashboard({ sentiment, actionItems });
});
```